# Questions and answers: plugins and telemetry destinations leaving beta

*These answers cover the Anthropic Ruby SDK, versions 2.21.0 to 2.24.0.*

**When did each resource become usable outside beta?**
Plugins and plugin marketplaces did so in 2.21.0 (2026-12-14). Telemetry destinations followed in 2.22.0 (2026-12-16).

**Did the beta methods keep sending beta values?**
No. The plugins methods and commands dropped `ce-plugins-2026-09-01`, a header that the API no longer needs. The beta telemetry destinations resource stopped sending a beta value by default.

**Can beta plugin code stay untouched?**
Not always. The method and CLI command for writing an installation setting changed from `set` to `update`, and the setting's target lost the `organization_member` variant. Nested plugin types became shared named types. Errors and details types for `scan_failed`, `scan_pending`, `registration_pending`, `plugin_name_taken`, `skill_name_taken` and `unsupported_charset` left the beta namespace without their Beta prefix.

**What about beta telemetry code?**
The beta resource lost its deprecated fields and matched the generally available API. Delivery status moved down a level: `last_success_at`, `last_error` and `last_error_at` sit under `delivery_health.traces`.

**Which field identifies a deleted telemetry destination?**
`telemetry_destination_id`. Version 2.21.0 added it and deprecated `id`, and with 2.22.0 the response had it instead of `id`.

**Was that ID change unique to telemetry?**
It was part of a wider move to resource-named fields on delete responses. `skill_id`, `message_batch_id` and similar fields came in 2.21.0, Claude Tag delete responses changed in 2.23.0 (2026-12-18), and more followed in 2.24.0 (2026-12-21). Each of those releases deprecated `id`.